# Why chunks need context: an introduction to Contextual Embeddings

Retrieval Augmented Generation (RAG) is the pattern that lets Claude draw on material you supply when it writes a response. That material can be an internal knowledge base, a codebase, or any other corpus of documents. Enterprises build RAG applications for customer support, for question answering over internal company documents, for financial and legal analysis, and for code generation.

A traditional RAG system does not retrieve whole documents. It splits each one into smaller pieces, called chunks, so that retrieval is efficient, and converts each chunk into an embedding, a vector representation that can be compared with a query. Many applications work well this way. Trouble appears when an individual chunk does not carry enough context on its own.

Contextual Embeddings address that weakness. The technique is part of Contextual Retrieval and is presented in the Claude Cookbook guide "Enhancing RAG with contextual retrieval", published on September 13, 2024. It changes one step of the pipeline: relevant context is added to each chunk *before* the chunk is embedded. Each embedded chunk is then of higher quality, retrieval becomes more accurate, and overall performance improves.

The guide reported a measured effect. Averaged across all of the data sources that Anthropic tested, Contextual Embeddings cut the top-20-chunk retrieval failure rate by 35%. Two qualifiers belong with that number. It describes failures within the top 20 retrieved chunks, and it is an average over the tested sources rather than a result for any single corpus.